Once a renewed server certificate is in place, you can skip the restart. That applies to Docker Compose deployments of MCP tunnels on Claude Platform (research preview) however the certificate was produced: by the setup component's `renew-cert` command with programmatic access, or by signing with `openssl` in the manual flow. The proxy picks up the new certificate automatically because it polls the path configured as `tls.cert_file`.